**Where `bash_20250124` is stable**

The bash tool (current version `bash_20250124`) lets Claude request shell commands for an application to run. Its status is stable on each of these platforms:

- Claude API
- Amazon Bedrock
- Amazon Bedrock (bedrock-runtime)
- Claude Platform on AWS
- Claude Models on Google Cloud (Anthropic managed)
- Claude Models on Google Cloud (Google managed)
- Microsoft Foundry